**My `main` is an ordinary synchronous function, and the Claude examples for Rust are full of `.await`. What am I missing?**

You need an async runtime and an async entry point. The Anthropic Rust SDK (in beta) is an async library for the Claude API, and it is installed together with Tokio, with the `macros` and `rt-multi-thread` features turned on:

```bash
cargo add anthropic
cargo add tokio --features macros,rt-multi-thread
```

Next, mark `main` with the `#[tokio::main]` attribute and make it `async`. The SDK's basic example returns `anthropic::Result<()>`, which lets you use `?` on SDK calls:

```rust
use anthropic::Client;

#[tokio::main]
async fn main() -> anthropic::Result<()> {
    let client = Client::from_env()?;
    // build params and await client.messages().create(...) here
    Ok(())
}
```